**Looping over a list stored in plugin settings**

A Claude Code plugin settings file can contain a list such as `list_field: ["item1", "item2", "item3"]`. To go through its items properly, convert the field to JSON and let `jq -r '.[]'` emit them one at a time. With the frontmatter already extracted into `$FRONTMATTER`, the conversion is `echo "$FRONTMATTER" | yq -o json '.list_field'`, and a single field is read the same way with `yq '.enabled'`. The YAML tool doing this work is `yq`, which the plugin-settings parsing guide of the plugin-dev toolkit proposes for complex YAML and installs with `brew install yq`.